**Decision Guide: Matching a Task to a DataRobot Agent Skills Skill**

The DataRobot Agent Skills plugin in the Claude marketplace divides its work among several skills. The questions below lead to four of them, following the descriptions in the plugin's listing.

**Is the task about datasets?** Uploading datasets, managing data, and validating data for DataRobot all point to `datarobot-data-preparation`. This skill offers tools and guidance for data upload, dataset management, data validation, and preparing data for DataRobot projects.

**Is the thing being made an AI agent?** For a user who wants to design, build, code, simulate, or deploy an AI agent to DataRobot, the match is `datarobot-agent-assist`. Its description excludes predictive models. Mentions of agent_spec.md, dr-assist, datarobot-agent-assist, dress rehearsal, or swarm are among the cues listed for it.

**Has the agent been implemented but not yet deployed?** When the goal at that stage is adversarial testing, evaluation, or hardening, `datarobot-agent-assist-simulate` fits. The terms associated with it include swarm simulation, attack testing, persistence testing, and evaluation criteria.

**Is the task a pipeline?** Setting up CI/CD (continuous integration and continuous delivery) pipelines for DataRobot application templates belongs to `datarobot-app-framework-cicd`. The skill provides guidance built on three tools: GitLab, GitHub Actions, and Pulumi, with Pulumi used for infrastructure as code.

The word "swarm" occurs in two of these descriptions. It is a cue for `datarobot-agent-assist`, and it appears as part of "swarm simulation" for `datarobot-agent-assist-simulate`.